`@anthropic-ai/sandbox-runtime`, called the sandbox runtime, is a package that wraps an entire process in Seatbelt or bubblewrap isolation, the same isolation that Claude Code's built-in Bash sandbox uses. When Claude Code is launched through it, the constraints reach beyond shell commands to the session's tools, hooks, and MCP servers. The package is a beta research preview, so its configuration format may change as it evolves.